A restaurant franchise produces kitchen operations guides with Claude on Microsoft Foundry (hosted on Azure). Guides that cover every station run out of room, and someone on the team suggests trying a Claude Fable model while also adding a way to continue unfinished output.

Continuing output is what Resumable Messages provide. The beta uses the header `resumption-2026-10-08`, pauses a long turn with a resumption token, and lets a later request carry on from the stopping point. On Microsoft Foundry (hosted on Azure), the Messages API lists seven models for it: Claude Opus 5.5, Claude Opus 5, Claude Opus 4.8, Claude Sonnet 5.6, Claude Sonnet 5.5, Claude Sonnet 5 and Claude Haiku 5.5. No Claude Fable or Claude Mythos model is on that list, so the team should pick from the seven.